# Incident walkthrough: a cleanup job breaks an EFS bucket

A company runs Enterprise Frontier Safeguards (EFS, in beta) with customer-owned storage, which sends its workspaces' Sealed Safety Data to its own Google Cloud Storage bucket. On Monday at 09:00, a cleanup job deletes a custom role, disables a key version and alters a grant. An engineer later notices that nothing new is arriving under `slab/` and informs the Anthropic account team.

The Admin API still reports `status.healthy` as `true` for the `active` bucket. That field reflects only the latest check and can outlast a failure, so the engineer sets it aside.

Next comes the clock. Anthropic retries failed writes, but data from a request made at 09:00 Monday can be lost unless the bucket is restored within about 46 hours, around 07:00 Wednesday. Retries end by about 72 hours, around 09:00 Thursday, and the data is then deleted. It would be unrecoverable, and it would not be diverted to Anthropic-managed storage. Every workspace stays on the bucket throughout.

Each change has its own repair:

* **The role.** Reapplying the setup won't restore a deleted custom role, so the engineer runs `gcloud iam roles undelete`, inside the 7-day window.
* **The key version.** It is only disabled, so `gcloud kms keys versions enable` is enough. A version scheduled for destruction would need `restore` beforehand.
* **The grant.** The engineer applies the setup again with unchanged values, checking that the plan destroys nothing. Changed settings are repaired the same way.

A change outside these categories would have gone to the Anthropic account team.